**A later call can start ahead of an earlier one**

Leaving one tool call unconfirmed does not block the calls that came after it. Once you allow a later call, it can get under way even though its predecessor is still waiting for your answer. Developers meet this behavior in Claude Managed Agents (beta, header `managed-agents-2026-04-01`) sessions with async tools, where the agent's scripts make the tool calls. An application that handles confirmations in such a session should expect calls to start in any sequence.